`No MCP servers` in Claude Code's `/mcp` panel means no Model Context Protocol (MCP) servers were found for the current directory. One common cause is having run `claude mcp add` from a different project. Local-scoped servers are tied to the repository root where you added them, or to the exact directory if you weren't in a git repository. Re-add the server from your current project, or add it with `--scope user` so it isn't tied to one:

```bash
claude mcp add --scope user --transport http claude-code-docs https://code.claude.com/docs/mcp
```